Each pull request for a new playground entry is scanned again after its author has already run the pre-flight scan on their own machine. The automated run repeats that identical pre-flight scan and adds a secret scan on top of it. Both are performed by the CI of the private source repository in which Anthropic staff add entries to anthropics/claude-code-playground, the Anthropic DevRel team's GitHub playground for Claude Code.